**Gap and Code Checks in the Prior Authorization Review Skill**

The Prior Authorization Review skill in the anthropics/healthcare GitHub repository is a Claude Code skill that helps health insurance payers review prior authorization requests from providers. Its first subskill, Intake & Assessment, follows the medical necessity assessment with two comparisons against the coverage policy.

Step 6, the Documentation Gap Check, asks whether the clinical data extracted from the request contains every document the policy requires. Each missing item becomes a gap record with three fields: `what` names the required document, `critical` says whether the omission is critical, and `request` carries the specific text asking for it.

```python
gaps = []
for required_doc in policy_documentation_requirements:
    if not found_in_clinical_data(required_doc):
        gaps.append({
            "what": required_doc,
            "critical": determine_if_critical(required_doc),
            "request": specific_request_text(required_doc)
        })
```

When gaps turn up, the skill directs Claude to list each one with its criticality level and its request. Claude is also told to note that medical necessity can still be assessed when the gaps are non-critical.

Step 7, the Code Alignment Check, turns to the ICD-10 diagnosis codes. It treats the submitted codes and the policy's covered codes as two sets. Their intersection gives the covered codes, and the difference gives the submitted codes that the policy does not cover.

```python
submitted_codes = icd10_codes
policy_covered_codes = lcd_details['covered_icd10_codes']

# Simple set comparison
covered = set(submitted_codes) & set(policy_covered_codes)
non_covered = set(submitted_codes) - set(policy_covered_codes)
```

The summary for this step shows which codes match the policy's covered indications and which are secondary or comorbidity codes. The skill then has Claude confirm that the primary diagnosis is covered.